**Picking the account and the alarm for tunnel renewals**

Access to Docker is the requirement for the user who renews certificates on a Docker Compose host of a Claude Enterprise MCP tunnel. Cron is one example of a scheduler that can run the work under that user once a day. Set up an alert for failures as well; the server certificate lasts 90 days. Unless you supply your own server certificate, the scheduled entry is the setup component's `renew-cert`:

```bash
cd /path/to/mcp-tunnel && docker compose run --rm -T setup renew-cert --output=dir:/data --renew-before=720h
```